**How hosts recognize an MCP App resource**

Hosts identify a Model Context Protocol resource as an MCP App resource by looking at the scheme of its URI. No fixed path layout is demanded after the scheme: in `ui://get-time/mcp-app.html`, the part `get-time/mcp-app.html` is the developer's own choice and could be arranged differently. The element that carries the signal to the host is the prefix, and for an MCP App's UI resource that prefix is `ui://`.